A travel-booking company builds a dashboard for the cases that Anthropic sends for review. The rows load correctly, but the panel meant to show what the user asked and what Claude answered stays blank. The developer searches the returned data for the text and finds nothing.

That is expected with the Safety Cases API (beta, part of the Compliance API). Safety Cases and Safety Notices never hold a message's prompt or response. On Claude Platform, the `read:compliance_review_cases` scope that a Console Admin API key gets automatically allows listing and reading those cases and notices, so it returns no conversation text.

Reading a flagged message is a separate step, and on Claude Platform it calls for getting an access token. The dashboard needs two paths: the Console Admin API key to list and read cases, and an access token to read each flagged message.